Farah's bookkeeping agent, built on the Claude Agent SDK, gets all its Model Context Protocol (MCP) servers, which supply external tools, from `.mcp.json`. Its first turn starts without pausing for her ledger server.

When `options.mcpServers` has no stdio, HTTP, or SSE server, these default waits apply to plugin and settings-file servers that have no cached tool list and don't provide the `permissionPromptToolName` tool:

- The wait is up to 2 seconds if tool search is off, the model lacks it, or `ANTHROPIC_BASE_URL` points to a gateway with `ENABLE_TOOL_SEARCH` unset.
- Otherwise it is up to 2 seconds for a named server or one that sets `alwaysLoad: true`, with no wait for other servers.

Farah can name the server by listing any of its tools in `allowedTools`, such as `mcp__ledger__*`. Before v2.1.284, naming a server had no effect on the first-turn wait.